**Creating and listing an organization's RBAC groups**

The path /v1/organizations/rbac_groups handles two jobs for role-based access control (RBAC) groups. A GET request lists the groups as an `RBACGroupsPageCursor`, and a POST request adds a new group and gives back an `RBACGroup`. Code written with the Anthropic TypeScript SDK does the first through `list` and the second through `create`, both on `client.organization.rbacGroups`.

```ts
// GET /v1/organizations/rbac_groups
client.organization.rbacGroups.list({ ...params })
// POST /v1/organizations/rbac_groups
client.organization.rbacGroups.create({ ...params })
```